Record Heartbeat is a beta endpoint of the Claude API, called with `POST /v1/environments/{environment_id}/work/{work_id}/heartbeat`. It records a heartbeat for one work item in a self-hosted sandbox environment, and that heartbeat maintains the lease on the work item. The path holds two parameters, both strings: `environment_id` and `work_id`. The pre-built environment worker in the SDKs and CLI calls Record Heartbeat automatically, so developers do not need to invoke it themselves.